**Does hosting your own tools limit model choice?**

No model in the Claude Managed Agents lineup is lost when tool execution moves onto your infrastructure. An agent built on `claude-fable-5-2` or `claude-sonnet-4-6`, for example, can have its tool calls run on your hosts. Selecting or changing the model means configuring the agent, not the environment that queues its sessions. The beta feature with this full model coverage is self-hosted sandboxes.